**Questions and answers: Chronograph, Claude Enterprise and MCP**

These answers follow Anthropic's case study of Chronograph, a portfolio monitoring and analytics platform for institutional private equity investors.

**Did Chronograph consider other AI platforms?**
Yes. It evaluated alternative platforms and then selected Claude Enterprise.

**What decided the choice?**
The team pointed to Claude's reliability for mission-critical applications, to the Model Context Protocol (MCP) and its ability to connect multiple business systems, and to Anthropic's commitment to AI safety, which it saw as aligned with strict security requirements for financial services.

**How long did the rollout take, and how was it organized?**
The rollout was structured over two months. Month one went to knowledge-sharing systems, in the form of searchable databases of successful prompts, Projects and Artifacts. Chronograph uses Projects for collaboration and Artifacts for rapid prototyping. Month two brought the launch of "AI Salons."

**What is an AI Salon?**
It is Chronograph's name for a session where colleagues demonstrate real-world applications, which accelerated adoption across teams.

**Is MCP only an internal tool at Chronograph?**
No. Chronograph also launched its own MCP server for clients. With it, clients connect the private capital portfolio data that they manage on Chronograph's platforms directly to Claude.

**Where is that server available, and what can clients do with it?**
It is listed in the Claude Partners Directory as a Claude direct connector. Private equity professionals can use Claude to analyze exposure analytics, fund performance and underlying company metrics across their complete private investment portfolio.